A junior developer at a wine merchant is reading the written guidance that came with his agent-building tooling. Suppose one passage describes a behavior one way and the sample implementation does it another way. Which should he follow?

The README of commerce-builder, the Claude Code plugin in the anthropics/commerce-agents repository, settles it in one sentence: "Where this plugin's text and the reference code disagree, the code is right." The plugin's text includes its six skills, such as `commerce-architecture`, and its four commands, such as `/add-commerce-flow`. The reference code is the code in the commerce-agents repository, on whose packages shopping and merchant agents are built. When the two conflict, he follows the code. The plugin's commands read that reference repo while they run, whether it is the current checkout, a local clone, or a fresh one.